Camille, an executive assistant, has begun letting Claude handle routine correspondence and scheduling. She wonders whether anything marks this work as done by an AI, and she was surprised when six people received a message after Claude shifted a meeting by half an hour.

Both points come down to how the write tools of Claude's Microsoft 365 connector behave. Emails that Claude sends include an attribution header identifying them as agent-initiated. File writes, calendar writes, and Teams messages aren't currently tagged, so a rescheduled meeting or a channel post carries no such marker. The six messages came from Microsoft 365 itself: when Claude creates or updates a calendar event, Microsoft 365 automatically sends attendees an invitation or update notice. Camille should expect even a small change to an event to reach its attendees.